`messages_str` is the string that carries the user messages in Anthropic's Python example of batch content moderation with Claude. It wraps every message in an XML-like tag whose ID is the message's index, and joins the tagged messages with newlines:

```python
messages_str = "\n".join(
    [f"<message id={idx}>{msg}</message>" for idx, msg in enumerate(messages)]
)
```

The finished string is inserted into the prompt between `<messages>` and `</messages>` tags, so the individually tagged items sit inside one enclosing block.